When the last entry in `messages` is an assistant turn, Claude Haiku 5.5 answers the Claude API request with an error. Making the final entry a user turn resolves it. The technique being rejected is called assistant message prefill, and its rejection counts among the breaking changes that developers meet when moving an integration from Claude Haiku 4.5 to Claude Haiku 5.5.